Three Zoom APIs, Update Recording Status, Update Auto Delete Field and Delete a call recording, form the entire API list of both call recording write scopes in the Zoom plugin's reference of classic OAuth scopes (anthropics/knowledge-work-plugins). What separates the scopes is whose recordings they describe. A user's own call recording information belongs to `phone_recording:write`, while all users' call recording information belongs to `phone_recording:write:admin`.